Tomasz is benchmarking three models for a spreadsheet-formula assistant: Claude Mythos Preview, Claude Opus 4.6, and Claude Sonnet 4.6. His harness can send a fixed reasoning allowance or leave it out, and he needs to know which configurations each model will take.

On Claude Platform, all three models support the same trio: extended thinking (thinking type `"enabled"` with a `budget_tokens` value), adaptive thinking, and effort. His harness can run each configuration on each model.

The difference is status. Claude Opus 4.6 and Claude Sonnet 4.6 still accept extended thinking, but it is marked deprecated on both. Claude Mythos Preview supports it without that per-model mark, although extended thinking as a whole is a deprecated setting. For production on Opus 4.6 or Sonnet 4.6, Tomasz should choose adaptive thinking and effort over `budget_tokens`.